Halfway through a bulk run that writes alt text for a stock-photo library, the on-call developer spots a typo in the prompt. She can see the job in her operations console, but the stop button returns HTTP 403.

The console calls the message batches routes of Claude Models on Google Cloud (Anthropic managed) while holding `roles/claude.viewer`, the read-only Google Cloud IAM role. Starting, removing and stopping a batch each need a permission of their own:

- `messageBatches.create`: `POST /v1/messages/batches`
- `messageBatches.delete`: `DELETE /v1/messages/batches/{message_batch_id}`
- `messageBatches.cancel`: `POST /v1/messages/batches/{message_batch_id}/cancel`

Of the predefined roles, only `roles/claude.admin` and `roles/claude.user` hold these three. Granting the console `roles/claude.user` on the Google Cloud project authorizes the cancel call. The same grant lets the console submit the corrected batch and delete old ones.